**Cutting output at a marker**

A game writer named Hugo has Claude produce one scene at a time, each closed with the line `END_SCENE`. His script currently searches every response for the marker and throws away whatever follows it.

The `stop_sequences` parameter of the beta Messages API does this during generation. It is an array of custom strings that cause the model to stop generating:

```json
{"stop_sequences": ["END_SCENE", "END_ACT"]}
```

When the model encounters one of them, the response's `stop_reason` is `"stop_sequence"`, and the response's `stop_sequence` field holds the string that matched. Hugo can read that field to tell whether a scene or an act has ended. If the model completes its turn naturally without hitting a marker, `stop_reason` is `"end_turn"`, so his script should handle both values.